**Getting the right fonts while building an MCP App**

On a developer's own machine, the fonts for an MCP App have to be installed by hand, and the download is at brand.anthropic.com/typography. Designers opening the MCP Apps Figma Community File will find both Anthropic Serif and Anthropic Sans used there. Once the app is rendered inside a Claude conversation, the host client delivers a typeface at runtime by way of its style variables, and the one it provides is Anthropic Sans.